# Decision guide: Claude in Chrome, the Claude apps, or your own hands

Claude in Chrome is the browser extension that lets Claude act in Chrome using your logins, permissions and context. It is offered to paid plan users on the Chrome web browser. Some browser activity suits it and some does not, and three questions sort most tasks.

**1. Is the task quicker to do than to describe, a matter of fine judgment, or something you want to learn?**
Handle it yourself. This group covers:
- one-time jobs such as a single click, a simple copy-paste or a quick edit
- highly subjective decisions that call for nuanced judgment
- learning by doing, such as exploring a new tool or coming to understand a workflow

**2. Do you need Claude to find the sources, or to weave many of them together?**
Use the Claude apps. They fit exploratory research, where you are not sure where to look and want Claude to discover relevant material. They also fit complex synthesis, such as a report drawing on dozens of articles or academic research that needs extensive citations.

**3. Does the work happen on a specific site?**
Use Claude in Chrome. It is the right tool for:
- taking action on particular websites: filling forms, clicking buttons, navigating interfaces, changing live pages
- repeating a well-defined, proven workflow through a skill or shortcut you have created
- specific, targeted tasks or information gathering that sit behind a login or depend on your permissions

| Request | Best fit |
|---|---|
| Fill out a vendor application on a website | Claude in Chrome |
| Write a heavily cited academic review | Claude apps |
| Fix one typo on a page | Yourself |